**Getting Claude to stop, sign the person in, and try again**

A travel startup's engineer, Mei, wants travelers to browse routes in Claude anonymously and log in only when they ask about their own trips. She also wants the original request to finish afterward, without the traveler retyping it.

Lazy authentication on an MCP connector does this: public tools work immediately, and OAuth waits for the first protected call. The trigger is a transport-level HTTP `401`, meaning the status of the HTTP response itself. On receiving it, Claude pauses the tool call, runs the OAuth sign-in flow, and retries that call. A tool error wrapped in a `200` causes none of those steps.

Mei's server should answer an unauthenticated protected call like this:

```http
HTTP/1.1 401 Unauthorized
WWW-Authenticate: Bearer error="invalid_token", error_description="Authentication required for this tool", resource_metadata="https://example.com/.well-known/oauth-protected-resource/mcp", scope="orders:read"
```

She substitutes her own metadata URL and scope.